**Q: Getting "Extra inputs are not permitted" on the `thinking` param, Claude API, Claude Sonnet 5.5 with `between_tools`. Why?**

Your `thinking` object has a field besides `type`. The 400 `invalid_request_error` follows this pattern, with the thinking type and the rejected field filled in:

```text
thinking.{type}.{field}: Extra inputs are not permitted
```

It appears when a request sends `display`, `budget_tokens` or `block_binding` together with one of the types that turn thinking off: `"disabled"`, or `"between_tools"`, which Claude Sonnet 5.5 takes in its place. Look at the `{field}` part of the message to see which input was refused. Then strip the object down so that `type` is sent alone:

```json
{
  "thinking": {"type": "between_tools"}
}
```